A freelance consultant is writing a short guide for a client's sales team, who travel often and may let an AI agent shop for their phone data abroad. She wants the guide to list, by exact name, every action that the agent would have available.

The plugin in question is Saily, an eSIM store in the Claude marketplace that offers mobile data plans for travel across 190+ countries. The Saily MCP server, which AI agents use to work with the store, provides six tools:

```
browse_plans
complete_order
create_checkout
get_payment_providers
get_payment_status
purchase
```

She can copy these names into the guide as they appear on Saily's listing. The listing also describes the server's abilities in words: agents can search plans, create checkout sessions, and complete purchases using Shared Payment Tokens (SPT) via Stripe's agentic commerce infrastructure.